**A 400 with no error code when flipping a rule**

An online travel agency has dropped a hotel data supplier, and an engineer wants Claude to stop reaching that supplier's host. She updates the existing rule with only this body and receives `400` with no error code:

```json
{"action": {"type": "block"}}
```

The rule is a domain entry in a Bundle, edited through the Claude Tag API, a beta for Claude Enterprise organizations only. Switching an entry between allow and block requires three fields to accompany the new `action` in one request: `ports`, `methods`, and `path_patterns`, all inside `match`, the object that selects requests. To block every request to the entry's hosts, she posts this body to `/domains/{domain_id}` under the Bundle's URL:

```json
{
  "match": {"ports": null, "methods": null, "path_patterns": null},
  "action": {"type": "block"}
}
```

Going from block back to allow needs the same three fields.